To learn what a given run of outside-counsel status drafts covered, and why anything was left out, a user of the litigation-legal plugin (in Anthropic's claude-for-legal repository) opens `_summary.md`, which lists what ran, what was skipped and the reasons. The same folder has the emails themselves as markdown, one `[slug].md` file for each matter drafted, with the matter's slug as the file name. That folder is `oc-status/[YYYY-MM-DD]/`, dated by day, and it is created per run of `/litigation-legal:oc-status`.